**Does picking a newer, more capable advisor mean I lose the ability to see what it says? Trying to work out the rule.**

The rule is a fixed list of models. With the advisor tool (beta, Messages API), your main executor model consults a second advisor model, and five advisors reply in plaintext: Claude Opus 4.8, Claude Opus 4.7, Claude Opus 4.6, Claude Sonnet 5 and Claude Sonnet 4.6. Their advice sits in the `text` field of an `advisor_result`. Any advisor outside that list, `claude-opus-5-6` included, returns an `advisor_redacted_result` whose data is in `encrypted_content`:

```json
{
  "type": "advisor_redacted_result",
  "encrypted_content": "EqQBCkYIBRgCIiQ5ZjE0N2M2OC0yYWIx..."
}
```

The executor still gets the guidance in both cases. Only your application is unable to read the encrypted form.